**Leaving an unsupported message in on purpose**

Removing a feature that the target model lacks seems like the obvious step, yet one Claude API retry starts by keeping it. If your retry of a refused request carries a fallback credit token, the message that sets per-message effort stays in the request. Should a 400 error come back for that message, resend with neither the message nor the token. A retry that never had a token simply omits the message. These rules apply to Claude Opus 4.8.